**Writing the JSON schema for a file-editing tool in the Claude API is taking me forever. Do I really have to spell out every command and field myself?**

You don't have to if you use Claude's text editor tool, because Anthropic already defines its schema. You switch it on with a short entry in the `tools` list of a Messages API request:

```json
{
  "type": "text_editor_20250728",
  "name": "str_replace_based_edit_tool",
  "max_characters": 10000
}
```

The `type` value identifies the tool version, and the tool's name is `str_replace_based_edit_tool`. The third key, `max_characters`, is optional and controls truncation when large files are viewed. It needs `text_editor_20250728` or a later version. Nothing in this entry describes the commands or their parameters. Your effort goes into the code that carries out the commands Claude sends.